How can code tell that an object from the Claude Tag API (beta, Claude Enterprise organizations only) is a Bundle credential? Its ID has the prefix `apc_`, found in `id`, and its `type` is always `bundle_credential`. In the Java SDK, `_type()` returns that type field. To find the owning Bundle, read `bundle_id`. To find out whether the credential is a read-only one, check whether the boolean `read_only` is `true`.